**Is my AWS org policy the reason the verify role can't be assumed?**

*Our platform team locks things down hard, so I suspect them. The first message on activation begins "Anthropic could not assume the verify role".*

It might be, but it's third on the list. For an Amazon S3 bucket in Enterprise Frontier Safeguards (beta), work through these in order when the Admin API's External Storage activate request returns that `message`:

1. **Role names.** A new bucket whose IAM roles have fixed names, such as `anthropic-efs-ingest`, fails this check. Delete that External Storage, register a new bucket name, and use Anthropic's setup file.
2. **Setup origin.** Otherwise, confirm you created the setup from Anthropic's setup file.
3. **Organization policy.** Check whether an AWS organization policy is blocking Anthropic.